# First-day tour: what a self-hosted Claude Managed Agents server does before you change anything

A new operator should know which behaviors come from defaults. The server reads its settings from one YAML file: `compose.config.yaml` on Docker Compose, or the `server.config` value of the server Helm chart on Kubernetes. This tour covers four areas that are worth checking early.

**Files API: off.** `files.store.backend` (`CMA_FILES__STORE__BACKEND`) has no default value, and the Files API stays off until it has one. The choices are `azure`, `gcs`, `s3`, and `directory`. The three cloud options need `store.backend: postgres`, and `directory` is meant for servers on one host.

**Dynamic workflows: on.** `workflows.enabled` (`CMA_WORKFLOWS__ENABLED`) starts as `true`, so agents can start workflow runs. Switching it to `false` does more than block runs, because agents that have workflows then can't start sessions.

**Sandboxes: claimed early.** `scheduler.sandbox_claim` (`CMA_SCHEDULER__SANDBOX_CLAIM`) defaults to `immediate`. A worker can start a session's sandbox as soon as the session is created, which keeps the wait for the first tool call shortest. The other value, `tool_call`, holds off until the first tool call that needs the sandbox, so a session that makes no such call uses none.

**Timeouts: four, all under `limits`.**

| What it governs | Setting | Default |
| --- | --- | --- |
| A model call as a whole | `limits.model_call_timeout` | `20m` |
| A silent model call response | `limits.stream_idle_timeout` | `5m` |
| An MCP tool call | `limits.mcp_call_timeout` | `4m` |
| A client's event stream | `limits.event_stream_idle_timeout` | `10m` |